**Three quick ones for the MCP Inspector web client: log to a file, go through a proxy, stop the browser from popping up?**

Each has an environment variable that the MCP Inspector's web backend reads.

- **Log file:** `MCP_LOG_FILE` names a file, and the backend appends its structured log to it as JSON lines.
- **Proxy:** outbound MCP connections follow the standard `HTTPS_PROXY`, `HTTP_PROXY` and `NO_PROXY` variables.
- **Browser:** `MCP_AUTO_OPEN_ENABLED=false` keeps the browser from opening at launch. When the variable is unset, the web client opens the UI on startup.

All three together look like this:

```bash
MCP_LOG_FILE=./inspector.log \
HTTPS_PROXY=http://proxy.example.com:3128 \
MCP_AUTO_OPEN_ENABLED=false \
mcp-inspector --web
```